**First step for the hidden-comment message**

The hidden-comment message on the Security posture page in claude.ai reads "This control's attestation has a comment that this page no longer shows for your organization." It appears only once **Attest** has been clicked in the dialog box, and the attestation carries no sign of it earlier. The first response is to contact your Anthropic account team. Do not repeat the save, do not ask another member to repeat it, and do not clear the attestation first.